**Catching every edit to Claude Tag instructions**

Instructions can be edited on a Slack channel or workspace and on a Claude Tag Bundle, so a complete search of the Activity Feed covers two event types. Channel and workspace edits record `ccr_agent_updated`, and Bundle edits record `ccr_agent_proxy_profile_updated`, which omits the instruction text. One name in `updated_fields` marks the change in both: `system_prompt_addendum`. Because the name is shared, the event type tells you where the edit happened. Use of the beta Claude Tag API requires a Claude Enterprise organization.